**How to count the tokens of an image prompt with the Claude Python SDK**

Claude's token counting endpoint, `messages/count_tokens`, returns the input tokens of a message before you send it, and it handles images as long as they arrive in base64. An `image` block with a `url` or `file` source produces an `invalid_request_error`, and the same holds for `document` blocks that carry PDFs. An image hosted on the web must therefore be downloaded and encoded first.

Start by fetching the bytes and converting them to a base64 string. Then place the string in an `image` content block whose `source` has `type` set to `base64`, a `media_type` and the `data`. Put that block in the user message next to any text.

```python
import base64
import anthropic
import httpx2

image_url = "https://platform.claude.com/docs/images/vision-example.jpg"
image_data = base64.standard_b64encode(httpx2.get(image_url).content).decode("utf-8")

client = anthropic.Anthropic()

response = client.messages.count_tokens(
    model="claude-opus-5-6",
    messages=[
        {
            "role": "user",
            "content": [
                {
                    "type": "image",
                    "source": {
                        "type": "base64",
                        "media_type": "image/jpeg",
                        "data": image_data,
                    },
                },
                {"type": "text", "text": "Describe this image"},
            ],
        }
    ],
)
print(response.json())
```

On `claude-opus-5-6`, this JPEG and its short instruction return `{ "input_tokens": 1028 }`. Read that value as an estimate, since the input tokens actually used when the message is created might be slightly different.

If your embedded image block sets `"oversized_image": "error"`, the counting call applies the same check as message creation. Whatever image the Messages API would reject under that setting is rejected at count time as well.